Each month, a finance analyst named Renée asks engineering what individual strands of agent work consumed. The engineers have been estimating from rough counts.

Get Session Thread, a beta Claude API endpoint for Managed Agents (`GET /v1/sessions/{session_id}/threads/{thread_id}`), returns one thread of a session with a `usage` object. The example looks like this:

```json
{
  "active_seconds": 0,
  "cache_creation": {
    "ephemeral_1h_input_tokens": 0,
    "ephemeral_5m_input_tokens": 0
  },
  "cache_read_input_tokens": 0,
  "input_tokens": 0,
  "list_cost": {
    "amount": "2500",
    "currency": "USD"
  },
  "output_tokens": 0,
  "server_tool_use": {
    "web_fetch_requests": 0,
    "web_search_requests": 3
  }
}
```

Token counts appear as `input_tokens`, `output_tokens`, `cache_read_input_tokens` and the two `cache_creation` fields. `server_tool_use` counts web fetch and web search requests, and `active_seconds` sits alongside them. In `list_cost`, the `amount` is a string rather than a number, paired with a `currency`. The engineers export these fields per thread for Renée.